A parent has a summer camp registration in PDF format, with blanks for a name, an age and a T-shirt size, and asks Claude to complete it. Filling PDF forms is one of the tasks listed in the description of Anthropic's pdf skill, a folder of instructions that Claude loads, published in the anthropics/skills GitHub repository.

The skill's main file, `SKILL.md`, does not spell out the form procedure. Its Quick Reference table names the tool for "Fill PDF forms" as "pdf-lib or pypdf (see FORMS.md)". pdf-lib is a JavaScript library and pypdf is a Python library. In the column where other rows give code, this row says only "See FORMS.md". The skill repeats the direction under Next Steps: "If you need to fill out a PDF form, follow the instructions in FORMS.md". For the camp registration, Claude is told to read that file and follow it.